`annotations.title` is the optional `title` string of `ToolAnnotations` in the Model Context Protocol (MCP) specification version 2026-07-28, and it gives a tool a human-readable title. It ranks second when a display name is chosen: the `title` on the `Tool` itself comes first, then `annotations.title`, then `name`. Like other tool annotations, it is only a hint. The tool below has no top-level `title`, so its display name is "Server Time".

```json
{
  "name": "get_current_time",
  "inputSchema": {
    "type": "object",
    "additionalProperties": false
  },
  "annotations": {
    "title": "Server Time"
  }
}
```